**Could you sanity-check my runbook?** *Decommissioning our EFS bucket on Google Cloud: revoke Anthropic's permissions, move the workspaces, then answer leftover Safety Cases.*

That runs backwards, and going out of order can lose data. For customer-owned storage in Enterprise Frontier Safeguards (EFS, in beta), where Sealed Safety Data lives in your own bucket, use this sequence:

1. Respond to each workspace's open Safety Cases and wait until they close.
2. Take every workspace off the bucket.
3. Send test requests with no sensitive data from each workspace, and list the bucket until no new objects arrive.
4. Stop any pipeline that applies the Terraform setup file.
5. Talk to your Anthropic account team and wait for confirmation that Anthropic has stopped using the bucket.
6. Remove only Anthropic's grants.